**The classification call in Step 4 of the claude-for-legal worker-classification skill**

Step 4 of the worker-classification skill in Anthropic's claude-for-legal repository has Claude state the most accurate classification for a proposed engagement, based on the results of the researched tests. The options are:

- Employee (W-2)
- Independent Contractor (1099)
- Temp via staffing agency
- Vendor/SOW (a company-to-company engagement)
- Unclear / close call

The last label applies when the facts cut both ways under one or more tests. In that case Claude must say which test is the problem and explain why.